A small studio runs an agent that drafts dialogue for a mobile adventure game. A helper script inside the agent's sandbox calls the Claude API with the studio's own key. The team has already cleared out a contractor's key, and the lead wants to close the ticket.

One more job remains for this `limited` cloud sandbox on Claude Managed Agents, which is in beta. The main migration leaves alone the keys of the session's organization, the organization that runs the session. Removing them is separate work with two parts: move the remaining calls that use those keys out of the sandbox, then remove the keys.

Calls that sandbox code makes with such a key escape the agent's tool settings, approvals, and budget. If the agent needs the helper's result mid-session, the studio can make the call from a narrow custom tool that its application runs and whose input it checks.